**Q: My understanding is that with Zoom's classic OAuth scopes, `docs:read:admin` is for looking at file metadata and `docs:write:admin` is what I need to create a doc. Have I got that right?**

You have. The classic scopes reference in the Zoom plugin (anthropics/knowledge-work-plugins repository) describes `docs:read:admin` as "Get basic info of the file" and associates two APIs with it: "List all children of a file" and "Get metadata of a file".

`docs:write:admin` is described as "Edit basic info of a file". Its two APIs are "Create a new file" and "Modify metadata of a file". So reading metadata and listing a file's children fall under the read scope, while creating a Zoom Docs file or changing its metadata falls under the write scope.